# Completeness, Formatting and Documentation in an Initiating-Coverage Model

The initiating-coverage skill in Anthropic's anthropics/financial-services repository holds the Excel model from Task 2 (Financial Modeling) to written quality standards. Three of them govern what the workbook contains, how it looks and how it explains itself.

**Completeness.** The workbook needs all 6 essential tabs: Revenue Model, Income Statement, Cash Flow Statement, Balance Sheet, Scenarios and DCF Inputs, where DCF stands for discounted cash flow. The cash flow statement and balance sheet must be full, with all line items, and the Bull/Base/Bear scenarios must be complete. Depth is set in numbers as well. The Income Statement should run to 40-50 line items. Within the Revenue Model, the product breakdown takes 20-30 rows and the geography breakdown takes 15-20.

**Professional formatting.** Color coding is to be consistent across the model, with blue text for hardcoded inputs, black for formulas and green for links to other sheets. The standard also asks for clear headers and labels, proper borders and shading, named ranges for key cells, and grouped rows that can be collapsed. Units are labeled clearly so that $ thousands and $ millions are not confused.

**Documentation.** Assumptions are recorded together with their rationale, in blue text cells with comments. This rule builds on the color scheme, since blue already marks an input that a user can change. Data sources are noted either in cell comments or in a notes section within the tabs. Complex calculations are explained with comments, and the methodology is described.